**Q: I'm new to skills in Claude Code. Can I hide one from the model but still run it myself from the slash menu?**

Yes, through the `skillOverrides` setting, which started working in Claude Code 2.1.129. The value you want is `user-invocable-only`. It hides the skill from the model only, so the skill remains in the `/` menu for you.

Here is how the three values compare:

- `off` hides the skill from both the model and the `/` menu.
- `user-invocable-only` hides the skill from the model only.
- `name-only` collapses the skill's description.

If you tried `skillOverrides` on an earlier version without results, note that 2.1.129 is the release that made it work.